**Output format of `/legal-response`**

The `/legal-response` skill belongs to Anthropic's Legal Productivity Plugin, kept in the GitHub repository anthropics/knowledge-work-plugins. It generates replies to common legal inquiries from templates and lays each one out in a fixed order: a heading that names the inquiry type, To and Subject lines, the response body, an Escalation Check and a list of Follow-Up Actions.

```
## Generated Response: [Inquiry Type]

**To**: [recipient]
**Subject**: [subject line]

---

[Response body]

---

### Escalation Check
[Confirmation that no escalation triggers were detected, OR flagged triggers with recommendations]

### Follow-Up Actions
1. [Post-send actions]
2. [Calendar reminders to set]
3. [Tracking or logging requirements]
```